A game studio's office manager asks everyone in chat each month how much they have been leaning on Claude, then guesses who belongs on a Standard seat and who on Premium. The answers are vague and arrive late.

If the studio is on a Team or seat-based Enterprise plan with usage credits enabled (credits that let members keep working after their seat's included usage runs out), an Owner can check the figures instead. The Spend limits by user section, where individual monthly caps are set, includes an MTD Spend column for each member. Owners can use it to follow members' usage patterns and to optimize seat assignments, so the manager can have an Owner review it before deciding who should move between seat types.